Exactly $200 USD a month, the Claude Ultra amount, is not over $200 USD, so a Console organization linked to Ultra is guaranteed only the Start usage tier, just like one linked to Max. A Claude Team plan with three Premium seats pools $300 USD and crosses the threshold. These included API credits don't count toward moving up tiers, and claiming them changes nothing else about the tier. What the $300 USD organization gets is a minimum of the Build tier.